**My state tracker assumes each workflow run goes running, maybe idle once, then ended. It crashed on a run whose first status event was idle. Is that a platform bug?**

The tracker's assumption is too strict. In Claude Managed Agents (beta), reaching the session budget pauses open dynamic workflow runs, but a model request already in flight can still start a run during that pause. Such a run might get `workflow_run.status_idle` as its first status event, with no `status_running` before it.

The "idle once" part needs fixing too. A run can pause and resume more than once, with its `workflow_run.status_running` and `workflow_run.status_idle` events alternating. Let the tracker accept idle as a first status and handle repeated switches between the two states.